`subject_prefix` ending in `*` carries a security warning when a Google Cloud workload federates to the Claude API through Workload Identity Federation (WIF). A federation rule, which decides which identity tokens may be exchanged for Anthropic access tokens, would then match arbitrary service accounts across every Google Cloud project. Any of those accounts could obtain a federated Anthropic token. The cause is the format of Google's `sub` claim, an opaque numeric ID without a stable prefix. Google tokens should never be matched with `subject_prefix`; the full ID belongs in `claims.sub`.